**Q: Besides the returns eligibility check, did the single-agent-loop-kit support-desk plan spot other prompt rules that could be handled in tool code?**

It named two more, both as suggestions. The plan from the 2026-10-08 audit in anthropics/single-agent-loop-kit classed the account rule "never print a full street address" (`account.md:4`, repeated in `router.md:20`) as an output rule. It said to consider having the tool return a masked address so the full one cannot leak.

The second came from the diagnostics prompt: "WARN lines are informational, ERR lines matter" (`diagnostics.md:3-4`). The plan called this a filter rule that could live in the log tool. Masking was not yet settled; the plan asked the owners whether it was OK to mask the address in `get_account` output.